**I assumed the ZSky plugin for Claude does its image work on some remote server and pulls in pictures from elsewhere. Have I got that right?**

No. According to ZSky's listing on the Claude marketplace, "Everything runs on your machine, on files you provide." That statement covers all of the plugin's jobs, including thumbnails and covers, ad sets in every placement size, product cutouts on backdrops, exact sizes, file conversion and contact sheets. The inputs are your own existing images, since the listing presents ZSky as a way to finish what you already have rather than to create new pictures.